# Annotated settings file: Sonnet and Haiku model IDs for a Bedrock application

An application that calls Claude on Amazon Bedrock's `bedrock-runtime` endpoint keeps its model names in one file. The variable names are the application's own.

```bash
MODEL_MAIN="au.anthropic.claude-sonnet-5"
MODEL_OLDER="au.anthropic.claude-sonnet-4-6"
MODEL_SMALL="au.anthropic.claude-haiku-5-5"
MODEL_SMALL_OLDER="au.anthropic.claude-haiku-4-5-20251001-v1:0"
MODEL_DEPRECATED="au.anthropic.claude-sonnet-4-5-20250929-v1:0"
```

**Every value has a prefix.** These are inference profile IDs, written as prefix, period, base model ID. A bare base ID such as `anthropic.claude-sonnet-5` returns HTTP 400 in most AWS regions, with a message that on-demand throughput isn't supported for it. A full ARN, `arn:aws:bedrock:{region}:{account-id}:inference-profile/{inference-profile-id}`, could stand in for any value.

**`au` is valid on all five lines, and `jp` would not be.** Claude Sonnet 4.6, Claude Haiku 5.5 and Claude Haiku 4.5 take `global`, `us`, `eu`, `jp` and `au`. Claude Sonnet 5 takes the same list minus `jp`, so replacing `au` with `jp` across the file would give the first line a prefix that isn't listed for that model.

**The last line points to a deprecated model.** Claude Sonnet 4.5 takes all five prefixes but is one of three deprecated entries. The others are Claude Opus 4.5 (`anthropic.claude-opus-4-5-20251101-v1:0`, with `global`, `us` and `eu`) and Claude Opus 4.1 (`anthropic.claude-opus-4-1-20250805-v1:0`, with `us` only). The retirement date that matters is on Amazon Bedrock's model lifecycle page, because partners set lifecycle dates on the platforms they operate and may depart from the Claude API schedule.

**Three lines name models numbered 4.6 or lower.** On Bedrock, those models don't support API version `2026-10-21`, the default of the latest Anthropic SDK. Code that calls them through that SDK should pin the SDK version it uses today.